Developers on the Claude API, Claude Platform on AWS, or Claude Models on Google Cloud (Anthropic managed) can get OpenTelemetry traces produced on the API side. Those three platforms are the ones that support API tracing. Combining it with Anthropic SDK tracing, so that a request's SDK and API steps land in one trace, depends on being on one of the three as well.